**I'm new to Docker and want to package my C++ Zoom Meeting SDK app for Windows. What should the Dockerfile contain?**

A template Dockerfile for Windows containers appears in the Zoom plugin's Windows Meeting SDK reference (anthropics/knowledge-work-plugins). It starts from the Windows Server Core image `mcr.microsoft.com/windows/servercore:ltsc2022`. Next it downloads the Visual C++ Redistributable, `vc_redist.x64.exe`, from `https://aka.ms/vs/17/release/` and runs it with `/install /quiet /norestart`. Finally it copies the SDK folder, the Release .exe and `config.json` into `C:\app`. `YourApp.exe` stands in for your executable's name, and Windows containers require a Windows-based Docker host.

```dockerfile
# Use Windows Server Core
FROM mcr.microsoft.com/windows/servercore:ltsc2022

# Install Visual C++ Redistributables
ADD https://aka.ms/vs/17/release/vc_redist.x64.exe C:\vcredist.exe
RUN C:\vcredist.exe /install /quiet /norestart

# Copy your application
WORKDIR C:\app
COPY SDK C:\app\SDK
COPY x64\Release\YourApp.exe C:\app\
COPY config.json C:\app\

CMD ["C:\\app\\YourApp.exe"]
```